**Showing long updates without exposing reasoning**

To let users follow both short and long progress updates from Claude Opus 5.6, an application renders two things: `text` blocks and any `thinking` block containing text. The longer updates travel in progress-update `thinking` blocks, which are blank by default. A beta option puts a summary in each one while keeping the reasoning hidden. Enable it by including the `thinking-display-updates-2026-08-18` beta and this setting in the Claude API request:

```text
thinking: {"type": "adaptive", "display": "updates"}
```